A graduate student's lab uses Claude on Google Cloud (Anthropic managed). He wants to send a few hundred paper abstracts for summarizing in one submission. A friend's script expects an `ANTHROPIC_API_KEY` variable, but he works with the `gcloud` command line tool.

To create a Message Batch (a group of Messages API requests processed together) on Google Cloud (Anthropic managed), the curl call authenticates with a Google application-default access token. The shell runs `gcloud` and places the printed token in the `Authorization` header, next to the version header:

```bash
-H 'anthropic-version: 2026-10-21' \
-H "Authorization: Bearer $(gcloud auth application-default print-access-token)"
```

He posts to `https://claude.googleapis.com/v1/projects/$ANTHROPIC_GOOGLE_CLOUD_PROJECT/locations/global/workspaces/$ANTHROPIC_GOOGLE_CLOUD_WORKSPACE_ID/invoke/v1/messages/batches` with `Content-Type: application/json`. The friend's `requests` body, with its `custom_id` and `params` entries, has the same shape on both platforms.